**Q: What happens in the ip-legal plugin's infringement triage when the facts involve more than one country?**

Claude is told to flag the issue rather than analyze it. The infringement-triage skill in Anthropic's claude-for-legal repository does not evaluate jurisdiction-specific defenses that lie outside the triage's jurisdiction scope. Jurisdiction is one of the items gathered at intake and recorded in the triage memo. If the facts cross borders, the skill directs Claude to flag that foreign-law analysis is required.

Suppose a triage is scoped to a US federal circuit and the accused knockoff is also sold abroad. The instruction is to note the need for foreign-law analysis and to leave the defenses specific to that other jurisdiction unevaluated.